**One parameter that blocks token redemption**

Despite the similar names, a refusal's credit token and one Claude API request parameter cannot travel together. If retry code attaches the token while that parameter is set, the API answers with a 400 `invalid_request_error`, and the remedy is to take the parameter out of the retry. The parameter is `fallbacks`, and the message from the fallback credit beta (`fallback-credit-2026-07-01`) is ``fallback_credit_token: cannot be combined with `fallbacks` ``.